Working out the URL that Anthropic's API actually posts traces to takes two checks. First look at `traces.endpoint_url`: if it is set, that full URL is used. If it is null, the API takes the OTLP/HTTP base URL and adds the path for the signal, `/v1/traces`. That base URL, shown in the same form in which it was registered, is the top-level `endpoint_url` attribute of the `anthropic_beta_telemetry_destination` data source in the Anthropic Terraform provider.